A simple PDF with some text and a line can be produced by drawing at explicit coordinates:

```python
from reportlab.lib.pagesizes import letter
from reportlab.pdfgen import canvas

c = canvas.Canvas("hello.pdf", pagesize=letter)
width, height = letter

c.drawString(100, height - 100, "Hello World!")
c.line(100, height - 140, 400, height - 140)
c.save()
```

The page dimensions are unpacked from `letter`, and vertical positions are written relative to `height`. Text takes an x value, a y value and a string; a line takes two coordinate pairs; `save()` writes `hello.pdf`. The drawing object is reportlab's `canvas.Canvas`, which the `pdf` skill in Anthropic's anthropics/skills GitHub repository uses for basic PDF creation.